Every quarter end, a controller named Kwame hunts for errors the slow way. He clicks through tab after tab, finds one mismatch, fixes it, and then stumbles on a bigger one an hour later that he would rather have handled first.

Claude in Excel changes the order of that work. Once it has read a workbook, it proactively identifies problems across multiple sheets, such as reconciliation gaps, duplicate entries and missing data. It presents everything it found upfront, so Kwame sees the list together and decides on priorities. He starts by asking Claude in the sidebar to walk him through the model. When the issues appear, he picks one with a reply like this:

```
Yes, please look at the reconciliation issue first.
```

The other items can wait, since Claude remembers what it flagged earlier in the conversation.